**Q: New MCP extension stages: are my import paths and git remotes about to break?**

They are not. SEP-3392 (Extension Lifecycle, created 2026-09-25), the Model Context Protocol proposal that defines the Experimental, Beta and Stable stages, renames no repository. Repository URLs, package names and module paths therefore stay what they were. The stage appears in the directory holding the specification (`specification/experimental/`, `specification/beta/` or `specification/stable/`) instead of in the repository name. Existing Experimental repositories, such as `experimental-ext-interceptors` and `experimental-ext-tool-annotations`, are left unchanged. One thing can break: a link to a specification file's old path on the default branch, if that specification was moved into a stage directory.